**A conversation about Claude Enterprise reporting**

*Engineer:* Our Claude Enterprise organization needs a usage report. Do I ask for an Admin API key?

*Platform lead:* No. For the Usage and Cost Analytics API, which is in beta, an Enterprise organization uses a key with the `read:analytics` scope. The primary owner creates it in claude.ai. Admin API keys and `org:admin` OAuth tokens are how Console organizations call it.

*Engineer:* I tried `GET /v1/organizations/analytics/usage` filtered to one workspace and got nothing back, with no error.

*Platform lead:* On Claude Enterprise, filters on `workspace_id`, `api_key_id` or `service_tier` match no rows. An unknown ID or a typo in `models[]` behaves the same way for any organization. Check `data_refreshed_at` too: if it is `null` and `data` is empty, no data has landed yet for any part of your range.

*Engineer:* I also need December 2025, and the new endpoints start at 2026-01-01. There are older reports under `/v1/organizations/analytics/`: `usage_report`, `cost_report`, `user_usage_report` and `user_cost_report`. Will they go further back?

*Platform lead:* Those four Enterprise reports are legacy, and they have the same earliest date and the same 456-day lookback. Their data arrives with the same delay of 4 to 24 hours, so they are no use for same-day numbers either.

*Engineer:* A colleague pulled 2025 figures from some legacy report.

*Platform lead:* That would be the other legacy pair, in the Admin API: `GET /v1/organizations/usage_report/messages` and `GET /v1/organizations/cost_report`. They have no date floor, which makes them the choice for dates before 2026-01-01 or beyond 456 days. Console organizations have both. Claude Models on Google Cloud (Anthropic managed) has just the usage report, and Claude Platform on AWS has neither. Note the different paths: one `cost_report` lives under `/analytics/` and the other does not.